A freelance copywriter named Tomás keeps one folder per client. He has seen tools drop files in odd places, and he wonders whether his new style rules will land in the client's folder or somewhere he would never look.

Tribe AI's Brand Voice plugin for Claude Cowork addresses this in its guideline-generation skill, which turns brand materials into voice guidelines. The skill tells Claude to resolve the save path, `.claude/brand-voice-guidelines.md`, relative to the user's working folder and not relative to the current working directory. It also instructs Claude to confirm the working folder path before writing anything.

The two locations can differ. The agent's working directory may not be the user's project root, and this is especially so in Cowork, where plugins run from a plugin cache directory. For Tomás, the intended destination is his own working folder.